**Inspecting an agent's custom tools from Terraform**

Four values describe each custom tool on an agent: what it is called (`name`, a String), what it is for (`description`, a String), the schema of its inputs (`input_schema`, a String) and its `permission_policy`. All four are read-only. The beta Anthropic Terraform provider, installed from `anthropics/anthropic`, returns them through the `anthropic_beta_agents` data source in the block `items.tools.custom`.

```
items.tools.custom.name
items.tools.custom.description
items.tools.custom.input_schema
items.tools.custom.permission_policy
```